A restaurant group stores its recipes and supplier lists in Notion, and a nightly job already syncs them using an integration token that begins with `ntn_`. A developer adding a menu-costing agent wants to reuse that token so that there is only one secret to look after.

The reuse won't work for the Notion MCP (Model Context Protocol) server in Claude Managed Agents. An `ntn_` integration token authenticates against Notion's REST API, and it will not work as a vault credential for the Notion MCP server, because the two are different auth systems. Hosted MCP servers such as `mcp.notion.com` typically require OAuth bearer tokens. The nightly job can keep its `ntn_` token for REST calls, while the agent needs an OAuth token stored in a vault (the credential store that Anthropic manages) and attached through `vault_ids` at session creation.